`workspace_id` is the preferred way to set where a Claude API Workload Identity Federation rule applies; `applies_to_all_workspaces` fits only a rule that must cover every workspace in the organization. `audience` is a separate setting, needed only if your workloads mint tokens with a custom audience. In Anthropic's Terraform provider, a rule for one workspace includes:

```hcl
workspace_id = anthropic_workspace.research.id
```